**The /grant-reporting skill: what it produces**

`/grant-reporting` is one of the fundraising skills in Claude for Nonprofits, used in Claude Cowork. It produces a draft grant report that follows the funder's own report form and gives a source for every figure. The draft is a first pass. Where the organization's documents lack a number or an explanation, Claude leaves a placeholder in brackets. The user supplies those missing figures, writes the explanations, and then submits the report to the funder.